Code that treats a thinking budget as a hard ceiling misreads the Claude API. On a model with manual extended thinking, such as Claude Opus 4.6 (`claude-opus-4-6`), the number is something Claude aims at when thinking, with no strict limit implied. Comparing it to the text that comes back also misleads, because the response returns a summary while the number concerns the full thinking. The field that carries this target is `budget_tokens`, sent as `thinking: {"type": "enabled", "budget_tokens": N}`. Claude 4.7 and later models reject that legacy form with a 400 error.